A parking app's engineer has edited the config so that idle sessions keep their files after a database restore. His plan is to scale the dispatcher back up by hand, but editing a file doesn't help unless the start applies it.

On self-hosted Claude Managed Agents, restart your workers, then start sandboxes with a command that applies workspace retention `0`.

On Kubernetes, run `helm upgrade` on each release of the sandbox chart, which starts its dispatcher. If it stops on a conflict over `.spec.replicas` alone, run it again with `--force-conflicts`. Don't scale the dispatcher up first, and don't use `helm rollback`, which can raise the value again.

On Docker Compose, use the terminal that started the servers:

```
docker compose up --build -d
```

`docker compose start` is no substitute, since it keeps the old value.